An error during creation doesn't prove that nothing was created. When the server returns an error or the connection drops, the new object may be sitting on Claude Platform with no entry in Terraform state, and a repeated request could make a second one. For that reason the Anthropic Terraform provider leaves most such creates unretried. Your next step is to check whether the object exists and, if so, to import it.